**Does the Agent tool launch anything besides ordinary subagents?**

*I've used Claude Code subagents for a while. Now I keep seeing "teammate" and "fork". Are those separate tools?*

Both come from the same Agent tool, under different conditions.

A **teammate** requires agent teams to be enabled. An Agent call that carries a `name` can then launch a teammate instead of a subagent. The difference is in how it reports: a teammate communicates back through team messages, whereas a regular subagent returns a result to the parent conversation.

A **fork** is available wherever fork mode is on. The Agent tool can then launch a forked subagent, which inherits the full parent conversation instead of starting fresh.